**A dashboard whose parts don't match its headline number**

Per-project bars on a dashboard add up to noticeably less than the headline figure, by more than the last few decimal places that rounding explains. Start by asking whether rows lacking a project or tag value were dropped. Next, see whether the two responses have the same `data_refreshed_at`, and resend both requests when they don't. With matching timestamps, verify that all pages were fetched, then resend both anyway. In the Usage and Cost Analytics API's beta project and project tag reports, the headline figure should come from the same request with its group-by values left out.